**Q: Claude Platform on AWS, Safety Cases: which workspace ID goes in the header, and which region do I call?**

You need no workspace ID, and any region works. Requests to the beta Safety Cases API on Claude Platform on AWS authenticate with your AWS credentials, and they don't need the `anthropic-workspace-id` header. You still send the `anthropic-version` header on every request.

For the endpoint, choose any region's base URL. Each region's base URL returns the Safety Cases of every region, so a single job pointed at one region sees all of them. The caller's IAM principal must have the Safety Case actions and the two AWS STS actions.